Wen reaches an aging warehouse-system server through a bastion machine. Her terminal connects fine, yet the Claude app on her laptop refuses. The bastion's configuration lists only older Diffie-Hellman methods for agreeing on encryption keys.

That list is the likely cause. For SSH remote sessions in Claude Desktop, the host must offer the `ecdh-sha2-nistp521` key exchange, and so must any jump host, which is the intermediate machine that a connection passes through. Claude Desktop refuses to connect to most servers that offer only `diffie-hellman-*` key exchanges. Fixing only the final server isn't enough when the bastion lacks the method. Wen should ask the administrator to make sure that `ecdh-sha2-nistp521` is in the `KexAlgorithms` setting on both machines and to reload the SSH server after a change.